**We run Claude Managed Agents on a self-hosted sandbox. Can I vault the env var that our deployment CLI logs in with?**

Not yet, because `environment_variable` vault credentials aren't supported on self-hosted sandboxes. Register a custom tool instead: the agent emits an allowed `agent.custom_tool_use` event, your application, which already holds the secret, makes the call and returns `user.custom_tool_result`.

Outside self-hosted sandboxes, `environment_variable` is the right credential type for a CLI, an SDK or a direct `curl` call from the `bash` tool that authenticates through an environment variable. The sandbox holds a placeholder, which is replaced with the real secret as the request leaves. The client therefore has to send the value verbatim in the request headers or body. A secret placed in the URL path is never substituted.